# Reviewer's checklist for an escalation brief

A support manager can check a brief against these points from the customer-escalation skill, which ships in Anthropic's customer-support plugin (anthropics/knowledge-work-plugins).

**Impact is quantified where possible**
- Breadth shows how many customers or users are affected and whether the count is growing.
- Depth separates blocked customers from inconvenienced ones.
- Duration gives the time elapsed and the time until the issue is critical.
- Revenue states the annual recurring revenue (ARR) at risk and any pending deals affected.
- Reputation notes whether the issue could become public or involves a reference customer.
- Contractual lists service level agreement (SLA) breaches and contractual obligations.

**Bug reproduction steps are complete**
- The environment is recorded, meaning browser, OS, account type, feature flags and plan level.
- The bug is marked as always reproducible, intermittent or limited to certain conditions.
- Evidence is attached, such as screenshots, exact error text, network logs and console output.
- Ruled-out causes appear, for instance the same behavior in Chrome and Firefox, or reproduction on a test account.

**A leadership escalation has grounds and an ask**
- Any tier may send it, usually senior support (L2) or a manager, to support leadership or the executive team.
- The reason is a high-revenue customer threatening churn, an SLA breach on a critical account, a cross-functional decision, a policy exception, or PR or legal risk.
- It contains full business context, revenue at risk, what's been tried, the specific decision or action needed, and a deadline.

**Support keeps the customer relationship afterward**
- Someone checks with the receiving team for progress.
- The customer gets updates even without new information.
- Severity is adjusted when things improve or worsen.
- Every update is documented in the ticket for an audit trail.
- Resolution ends with customer confirmation, updated internal tracking and captured learnings.